The setup guide for a ferry booking system has drifted away from the code it describes. A developer wants an agent to find the mismatches and has been pasting the guide and pieces of TypeScript and Rust into one enormous message.

Claude Managed Agents (beta) lets her hand over the real files. An agent can work with mounted documents such as `.txt` and `.md`, and with source code including `.py`, `.js`, `.ts`, `.go` and `.rs`; other languages work as well. After uploading each file through the Files API, she passes this Python list as `resources` when creating the session:

```python
resources = [
    {"type": "file", "file_id": "file_abc123", "mount_path": "/docs/setup.md"},
    {"type": "file", "file_id": "file_def456", "mount_path": "/web/booking.ts"},
    {"type": "file", "file_id": "file_ghi789", "mount_path": "/fares/lib.rs"},
]
```

Everything appears under `/mnt/session/uploads/` as read-only copies, so a corrected guide must be written to a new path.